Code Review, a plugin in the Claude marketplace on claude.com that automates pull request review, posts its feedback to GitHub as comments. Those comments include direct GitHub links, and the links carry full SHA hashes and line number ranges. A reader can follow a link to reach the exact code that the comment is about.